**Can I predict the citation class from what I send in?**

*Writing unit tests for a .NET wrapper around the Claude API. Before I mock responses, is there a rule for which citation class shows up?*

There is, and it follows the input that was cited. In the Anthropic C# SDK, a citation is a reference attached to a text block of Claude's reply, and its type maps like this:

- A plain text document gives `CitationCharLocation`.
- A PDF gives `CitationPageLocation`.
- A custom content document gives `CitationContentBlockLocation`.
- A `search_result` block gives `CitationsSearchResultLocation`.

Build each mock from that list. A test that sends a PDF should expect `CitationPageLocation`, and one that sends a `SearchResultBlockParam` should expect `CitationsSearchResultLocation`. Watch the spelling of that last class, which starts with the plural `Citations`.